**Shell commands in Claude Desktop Code sessions reach no host on a managed device. Where do I allow hosts?**

If the device's profile or policy leaves the local configuration in place and **Allowed egress hosts** is still **Not set**, the user adds the hosts in Claude Desktop's in-app configuration window. Open it with **Help → Troubleshooting → Enable Developer Mode**, then **Developer → Configure Third-Party Inference…**. Under **Capabilities > Allowed egress hosts**, enter the hosts that the shell commands need.

Administrators shouldn't fix this by adding `allowedEgressHosts` to a profile that sets no connection. That key would make the profile replace the user's configuration, and Claude Desktop would start with nothing to connect to.